# Citation Tags Compared: The Legal-Clinic Memo Skill

The memo skill (`/legal-clinic:memo`) in the legal-clinic plugin of Anthropic's claude-for-legal repository instructs Claude to mark each citation it suggests in a case memo scaffold with where that citation came from.

| Tag | Where the citation came from |
|---|---|
| `[Westlaw]`, `[CourtListener]`, or the MCP tool name | Retrieved from a legal research connector |
| `[web search — verify]` | Found through a web search |
| `[model knowledge — verify]` | Recalled from training data |
| `[user provided]` | Supplied by the supervising attorney or the case file |

The tags signal different levels of risk. According to the skill, citations carrying `verify` have a higher fabrication risk than citations retrieved by a tool, so they should be checked first. The tags are never to be stripped or collapsed, because they are the supervisor's fastest signal about which citations to verify.

A tool tag affects the order of checking, not the duty to check. The memo's cite-verification notice covers any framework rule, case or statute suggested in the scaffold, describing them as AI-generated and unverified. A student has to run a citation through Westlaw, CourtListener or the clinic's own research platform, for accuracy and current good-law status, before relying on it or placing it in client work. Citations left unverified are flagged to the supervisor.

A related rule, "No silent supplement", governs the move from retrieved citations to lower-confidence ones. If a configured research tool returns few or no results for a rule the memo needs, Claude is told to say so and stop. Filling the gap from web search or model knowledge without asking is prohibited, and the choice to accept lower-confidence material belongs to the supervising attorney.